**Q: Our gateway sometimes lets another vendor's LLM handle a step, then returns to Claude Sonnet 5.6. How do I record that step without invalidating Claude's thinking?**

Append it. A turn from another provider's model goes at the end of the conversation, as `text` and `tool_use` content, and Claude's earlier thinking stays valid. On models with preserved thinking, Claude Sonnet 5.6 among them, each thinking block is tied to the `system`, `tools`, and messages that came before it, and the prefix check fails a block if any of those change, which can mean a 400 error. Adding a turn at the end changes nothing ahead of the existing blocks. Keep sending the whole conversation, thinking included.